A web designer rebuilding an SEC-registered adviser's homepage receives the line "our clients retire earlier" and asks whether anyone can back it up. The SEC compliance checklist in Anthropic's Claude for Financial Advisors plugin (July 2026 snapshot) lists the seven general prohibitions of Rule 206(4)-1(a), part of the Marketing Rule, and the first three concern accuracy. Content is flagged if it includes an untrue statement of a material fact, or omits a material fact needed to keep a statement from misleading. It is flagged if it states a material fact that the adviser has no reasonable basis to believe it can substantiate upon SEC demand. It is also flagged if its information is reasonably likely to cause an untrue or misleading implication or inference about a material fact. Without support, the homepage line would meet the second prohibition.